**Why a Claude reply can contain two blocks**

Code that reads a Claude API reply may find the final answer in the second block of the assistant message, with Claude's reasoning in a block ahead of it. The first is called a thinking block and the second is a text block. A request such as "Write a short guide on recursion" would return the reasoning and then "A Guide to Recursion". This two-part structure replaces the single text block whenever the request enables extended thinking.